Aiko runs a game studio's support desk. Her workspace holds six agents, and she wants staff chatting through Claude to reach only two of them.

The Managed Agents MCP server (the TypeScript quickstart in anthropics/claude-quickstarts) reads `ALLOWED_AGENT_IDS`, a comma-separated list of `agent_…` IDs set in `.env` or as a deployment secret. Once she lists her two agents, the tools behave as follows:

- `list_agents` fetches exactly those agents and nothing else.
- `get_agent` and `create_session` refuse any other `agent_id`.
- Every tool that takes a `session_id` retrieves the session first and refuses unless its agent is on the list. The check runs before the send, interrupt, archive or stream.

A refusal always reads "not available through this server", whether or not the ID exists, so the message does not tell a caller which of Aiko's other IDs are real.